"We can turn it on next spring, when we build the season-over-season chart," suggests a product owner at a ski resort operator. The developer who will build that chart of staff Claude usage argues for turning it on now.

The chart would draw on the Compliance API Activity Feed, and the feed does not backfill. Recording begins when the Compliance API is first enabled for the organization, so this winter's activity would be missing if enablement waited until spring. Once recorded, activities are retained for 6 years, which covers several seasons of comparison.

One exception affects how he reads the earliest rows. If the organization is enrolled in Access Transparency, those events are recorded even while the Compliance API is off, so the feed can include some that are dated before the API was first enabled.